**The `archived_at` field**

`archived_at` is the field in which an archive response reports the archive timestamp of an agent in Claude Managed Agents (beta). Java and PHP name it `archivedAt`; C# and Go name it `ArchivedAt`. The Python SDK call that archives the agent, an irreversible operation that leaves it read-only, looks like this for an existing `agent` and SDK `client`:

```python
archived = client.beta.agents.archive(agent.id)

print(f"Archived at: {archived.archived_at.isoformat()}")
```